**Is `files` only for user uploads?**

*My Compliance API exporter reads `files` on user messages and skips it on assistant messages, since Claude doesn't upload anything. Safe?*

Skipping it can lose files. On a message returned by Get chat messages for a Claude Enterprise chat, `files` does hold what the user attached, in the form claude.ai stored it. That covers files and text attachments such as PDFs, images, spreadsheets, documents and pasted text, and it typically shows up on user messages. An assistant message can have entries in `files` too, however: files that Claude gave the user from a session in the cloud can be listed there. Read the array for both roles, and allow for it being `null`.